Looking up Dynatrace problems, vulnerabilities and exceptions corresponds to the tools `list_problems`, `list_vulnerabilities` and `list_exceptions`. Environment information, Kubernetes events and entities found by name correspond to `get_environment_info`, `get_kubernetes_events` and `find_entity_by_name`. These six lookup tools appear in the Claude marketplace listing of the Dynatrace MCP Server, a package flagged there as deprecated, with maintenance ended.